If the label "Billing API" no longer describes a credential that Claude uses from Slack, a request with just the new name fixes it, and the hosts and paths stay as they were. Omitted fields hold their values whenever you change a name, hosts, or paths. Not every change is that small: some, such as adding a host, require the secret in the same request. These are the rules for updating a Claude Tag Bundle credential in the Claude Tag API (beta, Claude Enterprise organizations only).